A mobile developer at a real estate firm has sent her helper all of the app-side code for joining Zoom-powered virtual tours. The helper says something is still missing and asks her to bring in the backend engineer.

The request follows the Meeting SDK triage intake in the Zoom plugin, a partner-built Claude plugin in the anthropics/knowledge-work-plugins repository. Among the inputs it collects for a Zoom Meeting SDK problem are the signature generation code, which is server-side, and the payload fields used in that signature: `mn`, `role`, `iat`, `exp` and `tokenExp`.

The backend engineer should copy and paste the code that generates the signature and show which of those fields it uses. The intake asks for exact values and formats, with secrets redacted. For `role`, the value is `role=0` when joining as an attendee and `role=1` when starting as host.